**`IMeetingBreakoutRoomsController` setup (Zoom Windows Meeting SDK)**

`IMeetingBreakoutRoomsController` is the breakout room controller of the Zoom Windows Meeting SDK, used from C++. The Zoom plugin's breakout rooms reference includes `meeting_breakout_rooms_interface.h`, obtains the controller from `pMeetingService->GetBreakoutRoomsController(nullptr)`, and passes an event handler to `SetEvent()`. That handler subclasses `IMeetingBreakoutRoomsEvent` and overrides `OnBreakoutRoomsStartedNotification(const wchar_t* stBID)` to respond when rooms start; here it is `MyBreakoutRoomsEvent`.

```cpp
#include "meeting_breakout_rooms_interface.h"

IMeetingBreakoutRoomsController* pController = 
    pMeetingService->GetBreakoutRoomsController(nullptr);

pController->SetEvent(new MyBreakoutRoomsEvent());
```